During a hospital wing's construction, project manager Olga has a supplier running late and needs the steering committee to choose between two flooring vendors. Past updates buried both matters in paragraphs, and nobody acted on them.

The template in the Operations plugin's status-report skill, from Anthropic's anthropics/knowledge-work-plugins repository, gives each kind of matter its own table. Risks and Issues records each risk or issue with its impact, its mitigation (what the team is doing about it) and its owner. Decisions Needed records each decision with its context, deadline and recommended action.

```markdown
### Risks and Issues
| Risk/Issue | Impact | Mitigation | Owner |

### Decisions Needed
| Decision | Context | Deadline | Recommended Action |
```

In Olga's `/status-report` output, the late supplier belongs in the first table and the flooring choice in the second.